**allowedPluginMarketplaces**

`allowedPluginMarketplaces` points Claude Desktop on 3P (Claude Desktop on a third-party provider) at a plugin marketplace that the organization hosts in git or over HTTPS. In this deployment, skills and plugins are distributed through configuration, and a marketplace is the recommended method. Updates roll out by changing one configuration value, with no need to push files to every device. The setting is also available in the Enterprise Admin Console.